The maintainer of a small project hosted on GitHub wants automatic code scanning and proof of how her releases were built. She has little time, and the specification she skimmed looked like weeks of work.

Anthropic's article "Preparing your security program for AI-accelerated offense" has a practical tip for both goals. Static application security testing (SAST) tooling that runs as a continuous integration action, with OWASP Top 10 and language-specific rule sets, is widely available. It exists both as open source and built into code hosting platforms, and Anthropic names CodeQL on GitHub as the most common starting point.

For build provenance, OpenSSF publishes a reusable workflow that produces SLSA Level 3 attestations from GitHub Actions. SLSA is a graded security framework for builds. Anthropic says adopting the workflow is significantly less work than the SLSA spec suggests.